# Understanding only, or a full move: two uses of the Code Modernization plugin

Both uses of the Code Modernization plugin for Claude Code can begin with the same command:

```
/code-modernization:modernize
```

After a couple of short questions about the goal, it finds the code, saves the answers a single time in `INTENT.md`, previews the road ahead and supplies the exact command to run first. Every subsequent command consults `INTENT.md`, which is why the user is never asked the same thing twice.

**Understanding only.** A user who has not settled on a goal can select *Understand it first*. This path yields four things: the assessment, the map, the business rules and a plan. No code is rebuilt.

**A full move.** According to the README, the plugin supports any language and any type of move. Three are named: upgrading to a newer version of the same technology, rewriting in another technology, and rebuilding on a new architecture. This route continues through building and proving the new code.

On either path the plugin leaves six decisions to a person and never takes them:

- answering the five questions of the preflight check
- confirming or correcting the business rules that look wrong, in `review`
- approving the brief, which is the phased plan
- accepting any difference that the proof turns up
- signing the proof
- applying the security patch

Three of these concern the analysis and the plan. Two concern the proof that follows a build, and the last concerns the patch from the security scan.